The (+) button in Claude's chat bar opens a way to browse files and attach one to the conversation, such as a JPEG photo of a handwritten recipe card. Drag and drop is the alternative: the user drags the file into the chat box area and releases it there. Claude supports various upload formats, so a recipe can arrive as a photo or as another file.